**Timeline: the Code w/ Claude 2026 Tokyo agenda around the agent decomposition workshop**

These times, all in Japan Standard Time (JST), come from the Code w/ Claude 2026 Tokyo agenda on which the "Tool, skill, or subagent?" workshop appeared. That agenda combined Founder stage sessions, Builder stage sessions and workshop sessions.

**08:30 – 09:30.** Check-in and breakfast were scheduled.

**10:00 – 10:30.** The Founder stage listed "Building AI-native across industries with NTT, Mizuho and Mercari".

**11:30 – 12:00.** Yuta Hayashi of Determinant, Inc. was listed on the Builder stage with "How to integrate Claude into your daily life", marked as presented in Japanese. Most sessions ran in English, Japanese ones carried a mark on the agenda, and live simultaneous interpretation in both directions was available for the whole event.

**11:45 – 13:30.** Lunch was scheduled.

**14:00 – 14:45.** Anthropic's Karan Sampath had the workshop "Tool, skill, or subagent? Decomposing an agent that outgrew its prompt", which took up the question of when an agent's logic should sit in a tool, a skill, or a subagent. Its format was hands-on: attendees were to take over a 402-line inventory agent, split it up live on Claude Managed Agents, and run evals (evaluations) after each change to see what flipped.

**15:45 – 18:00.** The closing reception ended the agenda.

**All day.** Demos were open for drop-in visits between sessions. Office hours, which were held in English, needed an advance sign-up.